A conversation resumed in Claude Code keeps, by default, the `--agent` value it was given before; Anthropic changed `--resume` to behave this way in version 2.1.32 of its agentic coding tool. That version also made it possible to summarize only part of a conversation, through an entry in the message selector labelled "Summarize from here".